**Question:** Claude Messages API text editor tool: which optional fields work on every version?

**Answer:** Five optional fields are shared by `text_editor_20250124`, `text_editor_20250429` and `text_editor_20250728` when you declare them in the `tools` array of `POST /v1/messages`:

- `allowed_callers`, an array of caller values such as `"direct"`
- `cache_control`, which may also be null
- `defer_loading`, a boolean
- `input_examples`, an array of maps
- `strict`, a boolean

They sit beside the entry's `type` and `name`. One further field, `max_characters`, which caps the characters displayed when viewing a file, is listed only on `text_editor_20250728`. Here is an entry that sets both booleans:

```json
{
  "type": "text_editor_20250429",
  "name": "str_replace_based_edit_tool",
  "defer_loading": false,
  "strict": true
}
```